"Deprecated" appears beside Claude Opus 4.5 in the Foundry model list, and the developer of a chess club's game-commentary bot has two questions: what the label means, and whether retirement dates published by Anthropic count for a model reached through Azure.

Both answers start at Anthropic's Model deprecations page. It defines lifecycle terms such as Deprecated and Retired, and its dates apply to Claude in Microsoft Foundry. There is one exception: where Foundry has its own date for a model, Deprecation history gives that date.

For `claude-opus-4-5`, the developer reads the definition and date on Model deprecations, then looks in Deprecation history for a Foundry-specific entry. If one is listed, that date is the one to plan the bot's upgrade around; otherwise the general date holds.